Elena is designing two automatic checks for a Claude Code plugin. One must judge whether a tool use is appropriate in context, and the other is a fast test that must give the same answer every time. She is unsure whether to script both in bash.

Claude Code hooks run in response to events and come in two types. Prompt-based hooks use LLM-driven decisions, and command hooks execute bash commands. The hook-development skill in Anthropic's plugin-dev toolkit advises focusing on prompt-based hooks for most use cases and reserving command hooks for performance-critical or deterministic checks. It credits prompt-based hooks with better edge case handling and easier maintenance, and lists their supported events as Stop, SubagentStop, UserPromptSubmit and PreToolUse.

Elena's judgment call becomes a prompt-based hook:

```json
{
  "type": "prompt",
  "prompt": "Evaluate if this tool use is appropriate: $TOOL_INPUT",
  "timeout": 30
}
```

Her fast, repeatable test becomes a command hook.